`CLAUDE_CODE_DISABLE_NONSTREAMING_FALLBACK=1` turns off the fallback in which Claude Code retries a failed streaming request without streaming. It suits the case where only the non-streaming route through your gateway is broken, which can surface as `API returned an empty or malformed response`. One exception remains: when the streaming endpoint itself returns `404`, Claude Code falls back to a non-streaming request anyway.

```text
CLAUDE_CODE_DISABLE_NONSTREAMING_FALLBACK=1
```